# Design note: choosing type for a blog layout generated with Claude

**Goal.** The team wants a blog post layout with stronger typography, generated with `claude-sonnet-5-5` through the Anthropic Python SDK. The approach is the typography-only prompt from the Claude Cookbook guide "Prompting for frontend aesthetics" (October 21, 2025), a block in `<use_interesting_fonts>` tags that is appended to the system prompt and addresses fonts alone.

**Candidate fonts.** The prompt sorts its suggestions into five styles. The editorial group suits a blog and holds Playfair Display, Crimson Pro and Fraunces. The distinctive group is the alternative, with Bricolage Grotesque, Obviously and Newsreader. Three groups were set aside for this project: code aesthetic (JetBrains Mono, Fira Code, Space Grotesk), startup (Clash Display, Satoshi, Cabinet Grotesk) and technical (the IBM Plex family, Source Sans 3).

**Pairing.** The prompt treats high contrast as the source of interest. Acceptable combinations are display plus monospace, serif plus geometric sans, or one variable font spread across weights. A layout in which headings and body text use two similar faces does not meet this principle.

**Weight and size.** The prompt asks for extremes, which gives the team two measurable checks on generated CSS:

| Property | Accept | Reject |
|---|---|---|
| Weight contrast | 100/200 against 800/900 | 400 against 600 |
| Size jump | 3x or more | 1.5x |

With 16px body text, a 3x jump puts the headline at 48px or larger. A 24px headline is a 1.5x jump and fails the check.

**Prompt lines behind these checks**

```text
**Pairing principle:** High contrast = interesting. Display + monospace, serif + geometric sans, variable font across weights.
**Use extremes:** 100/200 weight vs 800/900, not 400 vs 600. Size jumps of 3x+, not 1.5x.
```